**Claude Design: what a team can do with it**

Claude Design supports four kinds of design work once it is set up. For prototypes and mockups, a person describes a UI and gets a working interactive prototype. For microsites and landing pages, it creates polished single-page sites. For iteration, people annotate designs with inline comments directly on the canvas and ask Claude to implement the changes. For engineering hand-off, it exports design intent for use with Claude Code or an existing development workflow.